**`max_tokens` is one of two ways streamed tool input breaks**

`max_tokens`, as a stop reason on the Claude API, can mean that a response ended partway through a tool parameter and left the input cut off. Checking the stop reason exposes this, and the application then either retries the request with a higher `max_tokens` or repairs the partial input. The second cause is separate: fine-grained tool streaming (`eager_input_streaming`) sends fragments the server never validated, and they can combine into invalid JSON. Either way, the accumulated string has to be parsed with a guard.